# Worked example: keeping a Python agent out of `/etc` with a Claude Agent SDK hook

A hook in the Claude Agent SDK is a callback that runs on an agent event. `PreToolUse` is the event that fires before a tool call, so a callback registered there can stop the call. This Python example refuses any call whose `file_path` begins with `/etc`.

```python
from claude_agent_sdk import ClaudeAgentOptions, HookMatcher


async def block_etc_writes(input_data, tool_use_id, context):
    file_path = input_data["tool_input"].get("file_path", "")

    if file_path.startswith("/etc"):
        return {
            "systemMessage": "Remember: system directories like /etc are protected.",
            "hookSpecificOutput": {
                "hookEventName": input_data["hook_event_name"],
                "permissionDecision": "deny",
                "permissionDecisionReason": "Writing to /etc is not allowed",
            },
        }
    return {}


options = ClaudeAgentOptions(
    hooks={
        "PreToolUse": [HookMatcher(matcher="Write|Edit", hooks=[block_etc_writes])]
    }
)
```

Three fields in the returned dictionary do separate jobs. Setting `permissionDecision` to `"deny"` stops the tool call. The text in `permissionDecisionReason` is addressed to the model and explains the refusal. The text in `systemMessage` is addressed to the user and reports what happened.

The nesting differs between them. `systemMessage` sits at the top level of the output, beside `hookSpecificOutput`. The other fields, `hookEventName`, `permissionDecision` and `permissionDecisionReason`, are all members of `hookSpecificOutput`. For a path outside `/etc`, the callback returns an empty dictionary, which makes no decision and lets normal permissions apply.

To check the result, run the agent with these options, which register the callback under `PreToolUse` with the `Write|Edit` matcher, and ask it to create a file under `/etc`. Then read the message stream. The result of the Write tool contains `Writing to /etc is not allowed`, the same string that the callback supplied as its reason.